A paralegal supporting a three-lawyer litigation team is asked to pull up where things stand on "the supplier case." The team has several active supplier disputes, and he doesn't know which one is meant or what to type.

In the litigation-legal plugin of Anthropic's claude-for-legal repository, the skill for this is `matter-briefing`, invoked with one argument:

```
/matter-briefing [slug]
```

The slug is the name a matter is stored under, as in the folder `matters/[slug]/`. The skill is also meant for plain requests such as "brief me on [matter]" or "where are we on [matter]".

The slug is required, since the briefing concerns exactly one matter. If it is missing, or ambiguous like "the supplier case," the skill tells Claude to ask the user to pick from a list of active matters. The paralegal can choose the right dispute from that list.